# Troubleshooting: data seems missing after a Claude Desktop zip file import

This entry covers Claude Desktop connected to Claude for Government, after you import an export zip file from another computer.

**A project arrived without its files.** The zip file includes a project's files only when the project's folder is directly inside Claude Desktop's `Projects` folder, which defaults to `Claude/Projects` in your home folder. Hidden files such as `.env` are left out in any case, and so are the project's description and links. Folders that you added to a project or task move as paths only.

**Project files aren't usable in Chat.** Add the folder again and start a new chat.

**Claude isn't following a project's instructions.** The instructions do move, but you have to accept them on the new computer.

**Connectors are gone, or Always allow choices are lost.** This is expected. Access data isn't exported, which covers sign-ins and their tokens, connectors, and tool permissions such as **Always allow**.

**Skills, plugins, or scheduled tasks aren't working.** The file carries skills you saved, plugins you uploaded, and your scheduled tasks, and you turn on the ones you want after the import. Each kind imports only if your organization allows it. If you see **Not allowed by your organization**, ask your administrator to allow that kind of data, restart Claude Desktop, import the same file again, and click **Import as my own**.

**A local MCP server has no environment variable values.** For servers you added under **Settings > Developer**, the file holds the commands and arguments, if your organization allows these servers. Enter the environment variable values again. When the import offers the servers, click **Add** only if you recognize every command, because they start right away.